**Troubleshooting: `inferenceIdpOidc` has no effect in Claude Code**

*Symptom:* An administrator configured `inferenceIdpOidc`, the Claude Code setting for signing in to an LLM gateway with company accounts, but developers are not using company sign-in.

**Check the version.** The key needs Claude Code v2.1.347 or later.

**Check where the key was deployed.** Claude Code reads it from three on-machine managed sources only: the `managed-settings.json` file, the macOS plist, and the Windows HKLM registry. A copy delivered through server-managed settings, a per-user registry policy, or policy helper output is ignored. With no value set, the default applies and developers authenticate with a gateway credential.

**Check for a cloud provider variable.** Selecting a cloud provider through a variable such as `CLAUDE_CODE_USE_BEDROCK` makes Claude Code ignore `inferenceIdpOidc`.

**Check which app the developer runs.** Claude Desktop ignores Claude Code's key. It reads a key with the same name, `inferenceIdpOidc`, from its own configuration, so the Claude Code setting does not configure it.

**Check the gateway address.** The address set alongside the key has to start with `https`, so an `http` address does not qualify. Compare your file with this `managed-settings.json`, where the key's value is an object and the gateway address sits in `env`:

```json
{
  "env": {
    "ANTHROPIC_BASE_URL": "https://llm-gateway.example.com"
  },
  "inferenceIdpOidc": {
    "clientId": "YOUR_CLIENT_ID",
    "issuer": "https://login.microsoftonline.com/YOUR_TENANT_ID/v2.0"
  }
}
```